A team inside an organization may want its own internal app and have no developer to write it. One product in the Claude Marketplace addresses that case: an app-building platform powered by Claude, on which such teams build an app, ship it and run it themselves. The platform is called Base44, and its listing sums up the condition as "no developer required."